A news-digest app has sent the same prompts to `claude-sonnet-4-6` on the Claude API for a long stretch with steady results. One morning the developer notices small, unexpected differences in the output, although nobody has touched the code, and suspects that the model was quietly retrained.

The weights have not changed, because they are fixed for a given Claude model ID. What can change over time is the serving infrastructure around the model, which includes components such as the request router, safety classifiers and sampling logic. Occasionally an update to these produces minor differences in observable behavior while the ID and weights stay the same.

For a previously stable ID like this Claude Sonnet 4.6 one, an infrastructure update is the most likely cause. An updated model version would have shipped under a new model ID.